Austin Lau, a growth marketer at Anthropic, advises non-technical people who want to try Claude Code to think through which areas of their work are repetitive or could be automated, and then to begin with "a very, very small and easy thing." He holds that coding skill is not the requirement: "You don't need to know how to code. All you need to know is how to explain your challenge and what you're trying to solve in a very clear, concise manner."